Guessing at permissions has cost a translation agency's developer three new keys in one morning, each made by trial and error. The refusal from Claude Platform's Compliance API already spells out the gap. When a key lacks a required scope, the `permission_error` message lists both sides:

```text
Missing required scopes. Got: ['read:compliance_activities'] Needed one of: ['read:compliance_user_data', 'read:org_audit']
```

The list after `Got:` is what the key holds, here only `read:compliance_activities`. The list after `Needed one of:` is what this request would accept. "One of" means a single entry suffices: either `read:compliance_user_data` or `read:org_audit`.

To fix it, create a key that carries one of the listed scopes and resend the request; retrying with the old key does not help. The text is meant for a person to read. Since messages might be reworded, code should match on the status and `error.type`.